Having tried a small set of filings on Monday, a compliance trainer wants the standard demo set on Tuesday, but the download script halts as soon as she starts it. In the knowledge-wiki quickstart from anthropics/claude-quickstarts, the corpus is fetched by tier, a named set of documents, and the fetch needs a network connection:

```bash
python3 fetch_data_room.py --tier=core
```

The script puts one `.txt` file per document in `data_room/docs/`. It stops if it finds another tier's files there, which is what happened to her. The folder's contents matter because the build reads whatever is in it, leftovers included. She empties `data_room/docs` and runs the fetch again, after which the folder holds the 8 files of `core`, about 2.8 MB.